Owner access, in beta on Claude Enterprise, is turned on role by role. The setting sits on a role's Permissions tab, found in Organization settings > Roles. Once it is on, the people in that role's groups get full admin access, and the rest of the role's limits, such as which models, connectors, and features they use, continue to apply to them. The setting takes effect for members whose role is set to Custom.